While connecting an Azure vault to Claude for a real estate listing writer, a developer gets a chat message offering "the Anthropic app ID to authorize." He wonders whether to paste it into his terminal.

He shouldn't. For customer-managed encryption keys (CMEK) with Azure Key Vault, Anthropic reaches the key through its multitenant application, which has a fixed identity:

- **Name:** `anthropic-cmek-client-us`
- **Client ID:** `8635ae1a-3e5d-44e8-a4ed-e0f614466f87`

Use only this name and client ID, never ones sent by email or chat. The application requests no Microsoft Graph permissions. The role that the developer assigns lets it read the key's metadata and use the key to wrap and unwrap other keys. This command creates its service principal in the Entra tenant:

```bash
az ad sp create --id 8635ae1a-3e5d-44e8-a4ed-e0f614466f87
```